Friday's release plan at a furniture-moving marketplace has two items and no order: refresh the dependencies of the machine that runs the agent's home-built van-booking action, and switch a setting on that action in the agent's configuration. The lead asks which goes first.

The dependency refresh does. The booking action is a custom tool in Claude Managed Agents, served from a self-hosted worker, meaning a process on your own infrastructure that executes tool calls. Before `auto` or `always_ask` is set on a custom tool, the SDK serving that tool has to be upgraded.

The relevant SDK is the one in the worker, where `AgentToolContext` and `beta_agent_toolset(env)` (`betaAgentToolset(env)` in TypeScript) feed tools to `tool_runner()`. The `ant` CLI worker is not involved, since its fixed toolset has no custom tools. The plan becomes: upgrade that SDK, redeploy the worker, then set `auto` or `always_ask`.